# Lab exercise: trying Amazon Bedrock from a workstation with self-hosted Claude Managed Agents

**Goal:** make a self-hosted Claude Managed Agents server, installed with Docker Compose on a workstation, send its model calls to Amazon Bedrock.

**Prepare the AWS account.** Enable the models that your agents use. Then grant the AWS identity that the server will sign with these permissions:

- `bedrock:InvokeModel` and `bedrock:InvokeModelWithResponseStream`, on the models and inference profiles you use.
- `bedrock:ListFoundationModels` and `bedrock:ListInferenceProfiles`, on resource `*`. With these the server reads Bedrock's model lists, which lets agents use a model newer than the server's release. Setting `inference.list_models` to `false` skips that reading.

**Step 1: edit the settings file.**

```yaml
inference:
  provider: bedrock
  region: us-east-1
  #model_id_prefix: global.anthropic.
```

With the last line commented out, each model ID gets the default prefix `us.anthropic.`, which names a cross-region inference profile. Uncomment it to use a different family of profiles. An optional `model_id_overrides` map is also available in this block.

**Step 2: supply the credential.** The server signs with whatever the AWS SDK's default credential chain finds on the host. A workstation can use `AWS_PROFILE` or `AWS_ACCESS_KEY_ID`; elsewhere it can be a task role or a pod identity. On Docker Compose, you pass each variable and file to the server yourself.

**Step 3: apply the change.** Restart the servers. If step 2 touched `.env` or `docker-compose.yml`, run this instead, since a restart rereads neither file:

```bash
docker compose up -d
```

**Step 4: check the provider.**

**Extension question:** would the same variables work through the Kubernetes server chart? No. That chart passes no AWS, Google Cloud, or Azure variables, so a Kubernetes install uses the cloud's workload identity.